**Is archiving the end of the leak response for a "This is a beta tunnel" MCP tunnel?**

*We revoked the Tunnels API keys, removed the connectors, archived the research preview MCP tunnel in claude.ai and told Anthropic. Anything left? I'm unsure how far the exposure went.*

Possibly. To finish, follow the first of these cases that applies, if any:

* **A private key, cluster or host could be exposed:** use the procedure for responding to a compromised MCP tunnel. Each of the three counts as one of its cases, and it also covers an Owner's account that could be exposed.
* **An Owner's account could be exposed:** secure the account and check each tunnel.

If both a host and an Owner's account are in doubt, the first case wins, and the compromise procedure handles both.